Filtering a TRES Finance ledger link by a 4-byte hex method ID such as `0xa9059cbb` is done with `methodIds`, while filtering by decoded function name is done with `functions`. Specific transactions are selected by putting their hashes in `transactionHash`. For assets, automations, applications and protocols, the corresponding IDs go into `assets`, `automations`, `applications` and `protocols`. All seven are multi-select parameters whose values are joined by commas, as described in tres-ledger-link, a skill of the TRES Finance plugin for Claude Code.